**Q: Which Claude Code release brought in Opus 4.1?**

Claude Code 1.0.69, dated August 5, 2025, upgraded Opus to version 4.1. That upgrade was the only change listed for the release. It came one day after 1.0.68 (August 4, 2025), which had focused on Windows fixes, `/doctor` improvements and a new hook setting, and two days before 1.0.70 (August 7, 2025). If you are trying to work out whether an old installation predates the Opus 4.1 upgrade, print its version and compare it with 1.0.69:

```bash
claude --version
```

A number below 1.0.69 means the build is older than that change.